**Finding out why Google said no**

Claude tells Yuki, a platform engineer at a game studio, that its Google Cloud request was refused, but the message in Slack doesn't say why. She has been changing settings at random.

The better place to look is Google's audit log. With a Claude Tag Google Cloud identity connection, Claude exchanges a short-lived identity token at a workload identity pool, and the Security Token Service audit log entry records that exchange. If Google refuses it, the entry can show the reason, which Claude's own error doesn't show. Data Access audit logs for the Security Token Service API are off by default, so Yuki must enable them before she repeats the test.

An empty log needs care. Google doesn't log every refused exchange, so a missing entry doesn't mean that no token was sent.